**`/remove @Claude` and the stay-quiet request**

The Slack command below removes Claude Tag from the channel where it's run, after which Claude can no longer read or post there:

```
/remove @Claude
```

A lighter option works on a single thread. Claude Tag follows replies in a thread once that thread is active, and saying "stay quiet in this thread unless tagged" stops it from following. These are the two quietest ways of stopping Claude Tag from responding, and neither deletes data.